**Q: Here's what worries me about MCP event webhooks: couldn't an attacker subscribe using my URL and have the server flood me with POSTs? Signatures wouldn't stop the traffic.**

You are right that an HMAC signature stops deception but not flooding. SEP-3415, the Model Context Protocol (MCP) Events Extension (created 2026-10-05, status Final), addresses this reflection and amplification DDoS threat separately: endpoint verification is mandatory before webhook delivery is activated.

The verification result is cached per `(principal, url)`, where the principal is the authenticated MCP caller, so one principal's verification does not waive the challenge for another. The consent handshake bounds attacker-induced traffic to one POST per `(principal, victim-url)`. Subscribe rate limits and per-destination rate limits add further protection.